An error reply during era detection does not always mean that a Model Context Protocol (MCP) server is legacy (`initialize` handshake, `2025-11-25` and earlier). On both stdio and Streamable HTTP, the client checks what kind of error came back. If it is a modern JSON-RPC error that the client recognizes, the server is modern (revision `2026-07-28` or later) and the right move is a retry with a supported version; anything else identifies legacy. A typical recognized error is `UnsupportedProtocolVersionError`.